Answers about a product that are nuanced and keep changing do not fit well in a searchable knowledge base; they call for "some amount of taste-making around what is the current state of the product." That was the reasoning of Asana Chief Product Officer Arnab Bose, reported by Anthropic on September 29, 2026, for why a knowledge base would not have fixed an old problem. Sellers and customer success staff kept asking identical questions in a shared Slack channel, @-mentioning subject-matter experts every time, in the period before Asana brought in AI teammates, its name for its agents.